**One tool per task in MCP server design**

"One tool for each task" is a way to design an MCP server that sits on top of an existing API. An MCP server gives Claude tools to call. Under this approach each tool matches a job that people ask Claude to do, and the tool itself calls every API endpoint that job requires. The alternative is one tool per endpoint, which forces extra calls. For a company's meeting room API, a request like "Find a room for six people at 10 a.m." draws on more than one endpoint, so a per-endpoint design would cost Claude two tool calls.